Quality control and audits of medical and technical documentation depend on tracing content back to source data at a granular level, according to Katsuya Noguchi, CTO of the life sciences agent company Bluenote. In Anthropic's case study he said, "Claude allows us to deliver high quality, reliable outputs that can be traced back to sources for our clients." The case study accordingly calls Claude's citation capabilities crucial for Bluenote's regulatory documentation.